**Authenticating a flagged-message lookup at api.anthropic.com**

When you request a flagged message straight from Anthropic's own API host, the curl sample identifies you by placing the word `Bearer` in front of the value of `$ANTHROPIC_API_KEY`:

```bash
curl https://api.anthropic.com/v1/compliance/review/items/$ITEM_ID \
    -H 'anthropic-version: 2026-10-21' \
    -H "Authorization: Bearer $ANTHROPIC_API_KEY"
```

Claude Platform on AWS signs the same call with SigV4, and Google Cloud (Anthropic managed) uses a Google access token. On `https://api.anthropic.com`, the bearer token travels in the `Authorization` header of Get Review Item, the Claude API's beta Compliance API endpoint `GET /v1/compliance/review/items/{item_id}`.